**More tokens, smaller bill**

Seeing token usage per task climb after an upgrade can look like a cost regression, but spend on the Claude Platform depends on the rate charged for those tokens too. In Anthropic's SWE-bench Pro upgrade comparison, counted over 478 coding problems at shipped defaults, one newer model consumed more tokens per task than its predecessor and still saved money, because its lower per-token price outweighed the increase. The predecessor was Claude Sonnet 4.6, and the model with the saving was Claude Sonnet 5.